To keep working past November 30, 2026, some applications built on the Claude API have to change before that day, Anthropic said in a deprecation notice dated September 30, 2026. The applications concerned are those still calling Claude Sonnet 4.5. A developer checking whether an application is one of them can look for the model's API identifier:

```
claude-sonnet-4-5-20250929
```